`pytesseract` and `pdf2image` are the two Python libraries that the PDF skill's REFERENCE.md uses when text extraction runs into trouble. The file belongs to the research-agent demo in anthropics/claude-agent-sdk-demos, and it presents OCR (optical character recognition, which reads text from images) as the fallback for scanned PDFs. The example imports all of `pytesseract` and a single function, `convert_from_path`, from `pdf2image`.

```python
# Fallback to OCR for scanned PDFs
import pytesseract
from pdf2image import convert_from_path
```